**Trying out a custom skill after upload**

Checking that a newly uploaded custom skill works means sending it a prompt with the skill attached. With the Anthropic Python SDK, the request combines six arguments: the model (`claude-sonnet-5-5` here), a 4096-token output limit, a `container` naming the latest version of the skill, the code execution tool, the user message, and a `betas` list of three identifiers. The Claude Cookbook's October 15, 2025 tutorial passes them to `client.beta.messages.create` inside a helper it calls `test_skill`.

```python
response = client.beta.messages.create(
    model="claude-sonnet-5-5",
    max_tokens=4096,
    container={"skills": [{"type": "custom", "skill_id": skill_id, "version": "latest"}]},
    tools=[{"type": "code_execution_20250825", "name": "code_execution"}],
    messages=[{"role": "user", "content": test_prompt}],
    betas=["code-execution-2025-08-25", "files-api-2025-04-14", "skills-2025-10-02"],
)
```